**Q: Finished "Being the human in the loop" and it congratulated me on completing the course. Do I have the badge now?**

Not yet. In Claude Academy's AI Fluency for Students course, you earn the completion badge by taking the final quiz. "Being the human in the loop" is Lesson 5, and although it closes by congratulating you on completing the course, the quiz is not part of it. The final quiz is in the next lesson, the one that follows Lesson 5. Go on to that lesson and take the quiz to earn your completion badge for the course material.